Distance, elevation, duration and difficulty can appear next to photos, route details and links to komoot when Claude shows outdoor search results in an interactive map or carousel widget. These visual results come from the komoot connector in the Claude marketplace, which finds routes and highlights from komoot and can display them in either widget form.